# The practice profile in the Commercial Counsel plugin

At the center of the Commercial Counsel plugin (`commercial-legal`) in Anthropic's claude-for-legal repository is the practice profile, a plain-English document about a legal team that every other skill reads before doing anything. The plugin stores this configuration at the following path, and the file survives plugin updates:

```
~/.claude/plugins/config/claude-for-legal/commercial-legal/CLAUDE.md
```

The profile begins with the `/commercial-legal:cold-start-interview` command. The interview runs about ten minutes, and the user should come with 5-10 recently signed agreements ready to share. A larger sample helps: 20 agreements give a clearer pattern.

After that first run the profile is not static, and it improves as the plugin is used. The plugin prompts changes in two ways. Skills tell the user when an output relied on a default that should be tuned, and the `playbook-monitor` agent proposes updates when the team's practice diverges from its playbook. The user has three ways of making changes: re-running setup, editing the file directly, or telling a skill to record a new position.

The repository layout reflects this design. The `commercial-legal/` directory includes a `CLAUDE.md`, described as the team practice profile that is written by cold-start and edited by the user. Beside it are `.claude-plugin/plugin.json`, `.mcp.json`, `README.md`, `hooks/hooks.json`, a `skills/` folder and an `agents/` folder. The agents folder holds `playbook-monitor.md` along with two other agent files, `renewal-watcher.md` and `deal-debrief.md`.